Someone who wanted a Claude artifact to have a separate window and icon gained a way to do that on 2026-12-01, when Claude Desktop v18.19841.1 added the option to install an artifact as an app. The option arrived in beta, for macOS and Windows, and was unavailable in third-party deployments. An Enterprise plan needed an owner to switch it on first, and the policy templates included settings that let IT admins disable it on a computer.